**Q: My understanding is that /ship is billed differently from the Claude Ship agents. True?**

True. Running the `/ship` command in Claude Code counts as regular Claude Code usage. The Claude Ship agents, PR Steward and Claude Approvals, are billed on tokens through usage credits, separately from the plan's included usage. With `/ship`, announced on November 23, 2026, as rolling out in Claude Code, Claude opens the pull request for a finished change, reviews it, and works on feedback and failing checks while your session stays open. That activity falls under regular Claude Code usage, whereas the agents' work draws on usage credits.